`allTranscriptions` is the list that the Zoom plugin's React `LiveTranscription` example renders in its caption panel for the Zoom Video SDK for Web. It spreads the final captions from the `transcriptions` state array and the interim, still-updating captions from `interimMap` into a single array, then sorts that array by `timestamp` in ascending order.

```typescript
// Combine final and interim transcriptions for display
const allTranscriptions = [
  ...transcriptions,
  ...Array.from(interimMap.values()),
].sort((a, b) => a.timestamp - b.timestamp);
```